An instructor who needs to assess students' AI Fluency can draw on outcome, process, and reflection-based strategies, and can build rubrics that capture the 4D competencies. Guidance on applying those strategies and creating those rubrics is available on Claude Academy. It is found right after the Description-Discernment loop lesson, in the course called Teaching AI Fluency.